**Quick recipe please: grab the messages from whatever session ran most recently in my project.**

With the TypeScript Agent SDK, this takes two calls. `listSessions()` returns the newest session first, so a `limit` of 1 gives you the latest one, and `getSessionMessages()` then reads its transcript by ID:

```typescript
import { listSessions, getSessionMessages } from "@anthropic-ai/claude-agent-sdk";

const [latest] = await listSessions({ dir: "/path/to/project", limit: 1 });

if (latest) {
  const messages = await getSessionMessages(latest.sessionId, {
    dir: "/path/to/project",
    limit: 20
  });

  for (const msg of messages) {
    console.log(`[${msg.type}] ${msg.uuid}`);
  }
}
```

Keep the `if (latest)` check, since `latest` is `undefined` when the list is empty. The `limit: 20` on the second call returns at most 20 messages, and the loop prints each one's role and unique ID.